A nurse educator messages IT: she was told Claude Desktop would show that her hospital's HIPAA setup is active, but she sees nothing in the title bar.

The indicator is the **HIPAA configured** label, shown when a Claude Enterprise organization has the HIPAA configuration applied. The administrator has her restart Claude Desktop and open the account menu. Members who have unified Claude see the label only there, so an empty title bar can be normal.

If the account menu doesn't show it either, he checks two causes in order. First, he confirms in the account menu that she is signed in with her work account and, if several organizations are listed, that the Claude Enterprise organization is selected. Second, he asks the Primary Owner to check **Organization settings > Data and privacy**, because the configuration may not be applied yet.